**`ListAttachments`, `getEngagementEvents` and `getEngagementSurvey`**

These three Zoom Contact Center API operations read sub-resources of an engagement. Each is a GET request under `/contact_center/engagements/{engagementId}`. `ListAttachments` gets the engagement's attachments, `getEngagementEvents` gets its events, and `getEngagementSurvey` gets its survey. The partner-built Zoom plugin in anthropics/knowledge-work-plugins lists them in the Engagements tag of its Contact Center reference.

```
GET /contact_center/engagements/{engagementId}/attachments   ListAttachments
GET /contact_center/engagements/{engagementId}/events        getEngagementEvents
GET /contact_center/engagements/{engagementId}/survey        getEngagementSurvey
```